Mei teaches an evening programming class and has written a notebook that sorts customer emails with Claude. It runs correctly, but her students copied it without being able to change it for their own inboxes. She asks what separates a merely working example from a good one.

The cookbook-audit skill in the anthropics/claude-cookbooks repository, used to audit Anthropic Cookbook notebooks, answers that a good cookbook does more than help users solve today's problem. It also helps them understand the principles behind the solution, so that they recognize when and how to adapt an approach. According to the skill, users should come away able to make more informed decisions about AI system design, develop judgement about model outputs, and build skills that transfer to future AI systems.

Mei's revision therefore explains the reasoning behind each choice, so students can tell when the approach fits their case.